A portfolio manager at a small insurer holds a few dozen bonds and has been asked for a single document showing what they earn and what could hurt them. Her numbers sit in separate places: prices in one, issuer details in another, payment dates in a third.

The `/review-fi-portfolio` command is built for this job. It belongs to the LSEG Financial Analytics Plugin, a partner-built plugin in Anthropic's GitHub repository anthropics/financial-services. The command produces a consolidated fixed income portfolio risk and return report. It gets there by doing four kinds of work: pricing all holdings, enriching them with reference data, projecting cashflows, and stress testing the portfolio under rate scenarios. Because one command covers all four, she does not have to call each LSEG tool one at a time and assemble the results herself.